For a year, the nightly job of a municipal library's catalog-description tool printed a warning about a missing AWS region, and nobody acted on it because the job finished. The tool reaches Claude through Amazon Bedrock with the `anthropic` Python SDK. The night after the upgrade to 1.x, it dies on the line that creates the client, before any request is sent.

On 0.x, `AnthropicBedrock()` and `AsyncAnthropicBedrock()` warned and fell back to `us-east-1` when no region was configured. On 1.x that fallback is gone, and both classes raise `ValueError` at construction. The job has to supply a region, for example through the `AWS_REGION` environment variable or the constructor argument:

```python
client = AnthropicBedrock(aws_region=region)
```

The value should be the region the deployment is meant to use; `"us-east-1"` is correct only if the old default was really the one in use.